`skills/` in the sample `code-quality` plugin contains one subdirectory per skill, and each subdirectory has a `SKILL.md` plus a supporting folder. The plugin is the standard example in plugin-dev's plugin-structure skill, in the anthropics/claude-plugins-official repository. The `code-standards` skill has a `references/` folder, and the `testing-patterns` skill has an `examples/` folder:

```
skills/code-standards/SKILL.md
skills/code-standards/references/style-guide.md
skills/testing-patterns/SKILL.md
skills/testing-patterns/examples/unit-test.js
skills/testing-patterns/examples/integration-test.js
```